Making schema requirements explicit to Claude is the reason to pick a structured format for some agent state. Test results and task status have a defined shape, so they go in JSON or a similar format. General progress and context, such as what was just fixed and what to examine next, work well as freeform notes. For current Claude models (including Claude 4.6 and later models and Claude Haiku 4.5), that means structured data in JSON and unstructured text in a file such as `progress.txt`.